An existing schema may be full of constraints that Claude structured outputs don't support, such as `maximum` on a number or `minItems` set to 3 on an array. Sent to the Claude API unchanged, those features produce a 400 error whose details explain the problem. Rewriting by hand isn't the only route: transforming such a schema is something most of the SDK helpers can do. Note that Claude 5.5 and earlier models follow some different rules and limits.